**Q: A Claude model that has no thinking feature at all: would the Models API report `thinking.types.disabled.supported` as `false` for it?**

It's the reverse. On a model that doesn't support thinking, `supported` is `true`. The `thinking.types.disabled` entry in a model's `capabilities` object answers one question: does the model accept this setting, which turns thinking off?

```
thinking: {type: "disabled"}
```

A value of `false` means the model rejects `"disabled"` with a 400 error. A value of `true` means the model accepts the setting, but it doesn't guarantee that every such request succeeds. The Claude API can still reject a `"disabled"` request for another reason, one being an effort level that the model doesn't allow with thinking off. Keep error handling in place for either value.